**Hi! I just inherited our Claude Tag setup and I'm still learning my way around. When the repos on a Bundle get changed, does that show up anywhere, or do I have to compare the lists myself to notice?**

It shows up in the Claude Tag Activity Feed: a change to a Bundle's repositories records an event there. The Claude Tag Activity Feed events reference is where you look up which event that is.

A Bundle can give Claude access to GitHub repositories wherever it's attached in Slack, using a write access list and a read-only list. Those lists can be changed from two places: claude.ai, and the Claude Tag API, which is in beta and available to Claude Enterprise organizations only. They can't be locked, and the later change wins.